# Welcome note for a new engineer: working in our agents repository

Our Claude API agents, environments and deployments are files here, synced by `ant apply` (`ant` CLI 1.30.0 or later). The committed lockfile, `claude-lock.json`, records which resource each file created. You will meet four things in your first week.

**Your daily command.** After editing a file, run:

```bash
ant apply
```

With no arguments, it reconciles every file that the lockfile tracks. At a terminal it also lists resource files under the lockfile's directory that aren't tracked yet and offers to add them.

**Where new files go.** During a directory walk, the kind is settled by the first match among three checks: a top-level `type` field, then the immediate parent directory (`agents/`, `environments/`, `memory_stores/`, `deployments/` or `vaults/`), then a name that starts with the kind, as in `environment_staging.md`. Vault files (1.34.0 or later) can't rely on their names: `vault_staging.yaml` sets no kind, since other tools use `vault.yml` for secrets. Use `vaults/` or `type: vault`.

**Files that aren't resources.** Our README and CI configuration match none of those checks, so a walk skips them. Naming such a file on the command line changes that: a Markdown file is treated as an agent, and a YAML or JSON file produces an error.

**Your own prototype agents.** If you built an agent in the Claude Console or with `ant beta:agents create`, don't copy its settings into a file and expect `ant apply` to take it over. The command manages only what the lockfile holds, so you would get a second agent. For Console work, download it with **Export as code**. That download carries its own `claude-lock.json`, and applying it updates the resources you built in the Console.